A spoken script of 15 seconds or less fits in one clip, yet a short script is no reason to switch to the image-to-video (I2V) model. Claude's prompt refers to the reference photo as `@Image1`, states the action, quotes the speech and includes the lines "No music score. No subtitles or on-screen text." A 12-second, 9:16, 1080p example looks like this:

```bash
quickdesign video generate \
  --provider seedance \
  --reference-image ~/path/to/source.png \
  --aspect-ratio 9:16 --duration 12 --resolution 1080p \
  -o ~/output.mp4 --wait \
  -p '@Image1 in the same setting. <action>. He/She says: "..." No music score. No subtitles or on-screen text. Vertical 9:16 format.'
```

The QuickDesign CLI skill prescribes this single Seedance 2.0 R2V (reference-to-video) call.